**Share audiences: every member, a group, named members**

A share is a grant that the owner of a member-owned Claude Enterprise plugin makes in claude.ai. It has three possible audiences: every member of the organization, a group, or named members. The organization can turn off a kind of sharing in its claude.ai settings. Shares of that kind then give no one access for as long as the setting is off, yet the Plugins API keeps listing them, and nothing in the list indicates whether the setting is off.